**Q: Does order matter when ending Enterprise Frontier Safeguards for a customer? I was going to unmark them first and reroute afterward. No ZDR involved, and the profile stays.**

Reverse that plan. On Claude Platform, for a customer who keeps their user profile and won't be served with zero data retention (ZDR), ending Enterprise Frontier Safeguards (EFS) runs in this order:

1. Move their traffic off EFS, sending requests through the workspace without EFS with the user profile ID still included.
2. Remove the eligibility mark, either by turning off **EFS eligible** in the Claude Console or through the API.
3. Retrieve the user profile and check `programs.efs`, which usually becomes `null` within seconds.

Contact your Anthropic account team if the field has a value after 10 minutes. It can also keep its value when Anthropic approved the customer's own application.